A user who cannot find a summary of their Claude usage has three things to check: the plan, the memory setting, and the rollout. The feature in question, the monthly recap, is absent from Team and Enterprise plans and offered on Free, Pro, Max, and Ultra. With memory off, it does not appear. Because the release is gradual, some people on a supported plan with memory on may still be waiting for it. Region is not a barrier anywhere Claude is offered, and the supported platforms are the web, Claude Desktop, iOS, and Android.